An application that supplies its own access tokens to Claude Models on Google Cloud (Anthropic managed) can hand the SDK client a function or token source at creation time. The developer must cache and refresh the token, because the client requests one for each call (the Go client differs and caches the token until it expires). This option is the token provider: `bearerTokenProvider` in TypeScript, `tokenProvider` in PHP, `TokenSource` in Go, `.bearerTokenSupplier()` in Java, `GoogleCloudClientOptions.TokenProvider` in C#, `Auth::token_provider()` in Rust, and `token_provider` in Python.